A bioinformatician is about to let colleagues ask drug questions through Claude, and she wants to understand what happens when they do. Can a question alter anything, and which tools are involved in looking data up?

Querying through the DrugBank connector for Claude is read-only. Four tools handle it:

- `list_drugbank_skills` and `get_drugbank_skill` load usage guides.
- `explore_schema` returns the data schema, the description of how the data is structured.
- `run_query` returns structured results.

So a colleague's lookup can load guidance, inspect the schema and retrieve results without changing anything. Writing is a separate capability: the DrugBank connector can write to a user's own DrugBank projects when the user asks it to, and an organization's administrators can limit which actions are allowed. Connecting requires an active Biopharma OS account from DrugBank.